**The shape of Claude Code 101**

Claude Academy offers a course on Anthropic's Claude Code called Claude Code 101. Its lessons fall into four parts, which appear in this order:

1. What is Claude Code?
2. Your first prompt
3. Daily workflows
4. Customizing Claude Code

The opening two parts are equal in size, with two lessons apiece. Part one, "What is Claude Code?", begins with a lesson that carries the same title as the part and continues with "How Claude Code works". Part two, "Your first prompt", starts with "Installing Claude Code" and then moves to a lesson named "Your first prompt".

Both of these parts share a name with one of their own lessons, which can confuse a reader scanning the outline. The shared title sits in a different position each time. In part one, the namesake lesson comes first. In part two it comes second, after the installation lesson. Someone told to "open Your first prompt" should therefore check whether the whole part or the single lesson is meant.

Read together, the four opening lesson titles form a sequence: what the product is, how it works, how it is installed, and a first prompt. Installation is the third lesson of the course rather than the first, so a learner who follows the listed order meets two explanatory lessons before setup. "Daily workflows" and "Customizing Claude Code" come after these four lessons.